**We run on Claude Platform on AWS. Which `sk-ant-` key should I send to the Compliance API?**

None. On Claude Platform on AWS, Compliance API requests use the platform's credentials instead of an API key. The same applies to Claude Models on Google Cloud (Anthropic managed).

One more request type skips the key: reading a flagged message. That call takes an access token for flagged messages in place of a key.

Keep these cases in mind when you debug a bare 404 `Not found`, the response most Compliance API endpoints give when a request carries no accepted credential. The usual advice, to send a Compliance Access Key (`sk-ant-api01-...`) or Console Admin API key (`sk-ant-admin01-...`) in `x-api-key`, does not apply to those two platforms or to flagged message reads.